Enrique Vu builds a view that flags colleagues whose spending cap is only temporarily higher, and the flag never lights up for people whose cap comes from somewhere other than their own personal limit. That matches how the Claude API reports it. The `spend_summary` in a spend limit increase request is a per-member effective-limit row, and its `auto_raise` field is the `auto_raise` of the limit that `spend_limit_id` identifies.

The field is `null` unless two conditions hold: the row's `source` is the member's own per-user limit (type `user`), and that limit has an automatic raise. Only a Claude Enterprise member's per-user limit can have such a raise, which is set when an increase request is approved automatically.